# Timeline of a "Bot as Host" Session in Zoom Video SDK

The Zoom plugin for Claude, a partner-built plugin in `anthropics/knowledge-work-plugins`, describes a session creation pattern for cases where a bot needs to create and manage a Zoom Video SDK session. Each joiner is authenticated by a JWT (JSON Web Token) that holds a `tpc` claim, the topic or session name, and a `role_type` claim, where 1 means host and 0 means participant.

**Before anyone joins.** There is no session yet. Video SDK differs from Zoom Meetings here, since its sessions are not pre-created and need no API call in advance.

**Step 1: the bot joins with `role_type: 1`.** A session is created automatically when the first user joins with a topic, so the bot's arrival creates it. The first joiner with `role_type` 1 becomes host, so the bot is the host.

**Step 2: User A joins with `role_type: 1`.** Subsequent joiners with the value 1 become co-hosts, which makes User A a co-host.

**Step 3: the bot leaves.** User A remains co-host and is able to end the session.

**Step 4: User B joins with `role_type: 0`.** User B is a participant. The value 0 yields a participant whether that user joins first or later.

**Ending the session.** Only a host or co-host can call `client.leave(true)` to end the session for all. User A can do this. If User B calls `leave(true)`, only User B leaves.

According to the plugin's authorization reference, this pattern avoids the race conditions that come from assigning the host at runtime.